**Worked Example: Loading Team Rules Before a Refactor with Qodo Skills**

Suppose a developer plans to refactor a module in Claude Code and has the Qodo Skills plugin installed. The team wants its coding standards enforced on the change.

The plugin's instructions call for loading the rules before writing or modifying code, so the developer begins the session with:

```
load coding rules
```

Saying `get qodo rules` would serve the same purpose.

The skill responsible for standards is `get-qodo-rules`. It fetches the team's coding standards from the Qodo API and applies them during code generation, refactoring and review tasks. Refactoring is one of those three, so the developer's task is covered, and a later request to generate new code or review existing code would be covered as well.

The rules are scoped hierarchically across the organization, repository and path levels. For this developer, those levels correspond to the organization the team belongs to, the repository holding the module, and paths within that repository.

The rules are also organized by severity, and the developer can interpret the labels as follows:

1. An ERROR rule is mandatory, so the refactored code has to follow it.
2. A WARNING rule is recommended, which is one step less binding.
3. A RECOMMENDATION rule is optional.

If the refactor conflicted with one rule of each severity, only the ERROR rule would be a mandatory one. The WARNING rule would still be advised, and the RECOMMENDATION rule could be followed or left.